**What will I see when I list our systems with the claude-for-legal AI inventory?**

The ai-inventory skill in the ai-governance-legal plugin renders a compact table whose columns are ID, Name, Owner, Status, EU nexus, Role, Tier and Next review. One of the skill's example rows shows `sys-001`, Resume screening, owned by HR / Jamie, `in_production`, EU nexus yes, deployer, `high_risk`, next review 2026-08-01. Beneath the table come counts by tier and the line "N systems flagged for review within 30 days." On a list, Claude also offers more: "Want the full dashboard? Filter by status / tier / EU nexus / owner. Say the word."